While drafting a geography worksheet, a student teacher gives the first task a chart to fill in and leaves it off the third. He wonders whether to add a friendly note telling students the chart is gone.

The social studies reference for Anthropic's `k12-lesson-differentiation` skill tells Claude not to write such notes. A printed support like his chart is a scaffold, and rule R6, "Invisible modifications," says: "Do not announce scaffold removals to students."

If a scaffold appears in Task 1 but not in Task 3, its absence is silent, with no label, aside or comment. The reference gives two examples of wording to avoid: "(No annotation frame this time)" and "Try it without the organizer". The scaffold simply does not appear, so that students encounter the task on its own terms. By that standard, his third task would print only the task itself.